**Q: If my portfolio platform returns a benchmark figure, that's my client's benchmark, so the prep doc can just use it. Isn't that how the pre-meeting skill works?**

No. The pre-meeting skill in Claude for Financial Advisors warns that a platform's benchmark fields can return a plausible return for an asset-class index rather than the household's assigned benchmark, which it calls "a real figure answering a different question."

Claude is told to present a benchmark return as the household's only when the data ties it to that household or account. A performance report that states the household's benchmark does so; a bare benchmark field returned for a position or an index does not. Otherwise Claude names what the return is measured against, or marks the comparison "— pending assigned benchmark".